**Showing a person which desktop tool is about to run**

A prompt such as `Allow the "left_click" tool?` lets a human approve or stop each action of a Claude desktop agent. The SDK asks no one on its own, so the question comes from your function, `askUser` here. In the beta TypeScript computer toolset you wire it up through the `confirm` option of your driver, `MyDesktop`, and the tool name inside the quotes is read from `ctx.member`. The toolset's safety steps still need reading before any run on a machine that is not a throwaway.

```typescript
const desktop = new MyDesktop(display, {
  confirm: (ctx) => askUser(`Allow the "${ctx.member}" tool?`)
});
```